The "Output Formatting Guidelines" in `email-agent/agent/CLAUDE.MD`, a file of the email-agent demo in Anthropic's anthropics/claude-agent-sdk-demos repository, tell the demo's agent how to present email results. Results should use markdown for readability, and important information such as subjects and senders goes in bold. Output is to be limited to a reasonable amount, which the file puts at 20-50 emails. Relevant metadata, namely date, sender and attachments, should be included.